A product manager with no law degree is setting up a launch-review assistant and wonders whether it will assume she is an attorney. In the product-legal plugin from Anthropic's claude-for-legal repository, the practice profile written by the cold-start-interview skill asks exactly that. Its "Who's using this" section holds one of three roles:

```markdown
**Role:** [Lawyer / legal professional | Non-lawyer with attorney access | Non-lawyer without attorney access]
**Attorney contact:** [Name / team / outside firm / N/A — fill in if non-lawyer]
```

If her company works with an outside firm, she is a non-lawyer with attorney access, and the firm goes in the attorney contact field, which is filled in for non-lawyers. The role matters because it selects the header placed on the plugin's memos and triage replies: lawyers get a privileged work-product marking, while non-lawyers get a research-notes marking.